`private_key_jwt` is a client authentication method that Model Context Protocol (MCP) clients MAY use when they register through Client ID Metadata Documents, under version 2026-07-28. One place where it applies is requests to the token endpoint. Using it calls for appropriate JWKS configuration, which is described in Section 6.2 of the IETF Client ID Metadata Document draft (draft-ietf-oauth-client-id-metadata-document-00).